**Q: First day here. I ran `claude` and a login screen came up. We're supposed to go through the company's LLM gateway, so what do I pick?**

Check the screen's title. If Claude Code shows **Sign in to your organization's gateway**, press Enter and complete the sign-in with your company account.

Any other login screen leaves you two routes. You can ask your administrator how you're expected to sign in, or you can set up the gateway in Claude Code yourself. The gateway is the proxy your organization runs between Claude Code and the model provider, and configuring it on your own requires its base URL and a credential, both supplied by your gateway team.